**Tunnel token on an MCP tunnel's page**

A **Tunnel token** appears on a tunnel's page, in place of a banner or **Beta token**, when the Claude Enterprise organization doesn't have access to MCP tunnels. During a compromise response, what you can do with that token decides which instructions apply. If you can show its value, follow the steps for a tunnel whose banner reads "This is a beta tunnel." If you can only rotate it, follow the steps for a **Beta token**.